With 25 cases and 2 reps, a pass-rate eval for a Claude application has a noise floor of roughly ±14 points, so a smaller improvement cannot be resolved. An audit treats a noise floor larger than the effect sought as a defect that actively misleads. Hand-picking the worst-scoring cases as the training slice earns the same rank, under the name "a split selected by score". The split has a small fix: re-draw it at random, stratified by `tags[0]`.